**I assumed `--beta` was a flag that `ant models list` would always have. Is it still there in `ant` 2.0.0?**

No. Version 2.0.0 of the `ant` CLI is the first to use Claude API version `2026-10-21`, and its `ant models` commands no longer take `--beta`. The flag belongs on the `ant beta:models` commands now, so only the command name changes:

```bash
# Before
ant models list --beta "$BETA"

# After
ant beta:models list --beta "$BETA"
```

The removal covers the `ant models` commands as a group, so review each one that you run with `--beta`. The SDKs made the matching change: their non-beta Models methods dropped `betas`, and beta headers go through the beta Models namespace.